On a sailing school's website, instructors press a button and Claude drafts a 20,000-word coastal navigation manual. The draft ends halfway through a sentence about tides because the response reached its length limit. Pressing the button again produces a new manual, and the instructors wanted the remainder of the one they had already started reviewing.

Resumable Messages, a beta feature of the Claude API, fits this problem. It lets a single assistant turn span several requests. With the `resumption-2026-10-08` beta header and `resumption` set to type `enabled`, a long response from a supported model such as `claude-opus-5-6` can pause and return a resumption token. The site then sends a later request with the complete blocks and that token, and Claude carries on with the same manual instead of beginning another. Short responses might get no token, since the feature is intended for long ones.